With the current Model Context Protocol (MCP) specification being stabilized for release, a Working Group member named Jonas suggests pausing all meetings until it ships. Another member wants the opposite: merge their next-version edits into the specification right away.

Neither fits SEP-3398, the MCP release cycle proposal accepted 2026-10-14. Working Groups carry on throughout the cycle with drafting, prototyping, gathering community feedback and running internal reviews, so Jonas's group has no reason to stop.

The limit concerns where the work lives. Specification changes meant for later releases remain in proposal branches or pull requests until the current release is published. The group can refine its text, test a prototype and collect comments on an open PR, and keep those edits unmerged while the current release is still being prepared.